Kofi, a backend engineer at a tutoring company, wants his server to send a thank-you note after each lesson through Zoom's mail service. His first instinct is to post the recipient, subject and body as separate JSON fields.

The Zoom Mail reference in the partner-built Zoom plugin for Claude (anthropics/knowledge-work-plugins repository) points him to a different shape. It states that emails handled through the Zoom Mail REST API must be RFC 2822 compliant and base64 encoded. Its example builds one message string with From, To and Subject header lines, a blank line and the body, then encodes it:

```javascript
function generateEmailMessage(from, to, subject, body) {
  const message = `From: ${from}\nTo: ${to}\nSubject: ${subject}\n\n${body}`;
  return btoa(message);  // Base64 encode
}
```

Kofi then sends the encoded string as the `raw` field of the JSON body in a POST to `/emails/mailboxes/{email}/messages/send`. The reference's draft example encodes messages the same way.